**Can I flag an account as "customer pays" the moment the link callback succeeds?** *Seems like approval would already have filtered out anyone ineligible.*

A finished link isn't proof of billability in the Linked billing beta. Organizations billed through a cloud marketplace (AWS, Google Cloud, or Azure) can't be charged for Claude API requests this way, and the refusal comes at one of two points: when the organization tries to link, or on every request that you bill to it. A marketplace-billed customer can therefore be linked while none of its requests can be charged to it. To serve that customer, send its requests as ones that you pay for, provided Anthropic hasn't limited your organization to billing customers.